`advisor_tool_result` is the block that carries the advisor model's guidance back to the executor model when a Messages API request uses the Claude API's beta advisor tool. In a streamed response it comes complete inside one `content_block_start` event, with no deltas to accumulate. The executor's output then starts streaming again. A `message_delta` event follows the result and holds an updated `usage.iterations` array that reflects the advisor's token counts.